**One of our PHP workers has to use a particular Anthropic API key that gets handed to it at runtime. How do I pass it in?**

Use the named argument `apiKey` on the `Anthropic\Client` constructor:

```php
use Anthropic\Client;

$client = new Client(apiKey: 'your-api-key');
```

In your worker, the runtime value goes where the placeholder string is. Needing to inject one specific key is exactly the situation this option exists for, and it should be limited to that. Everywhere else, and especially in local development, call `new Client()` with no arguments so the Anthropic PHP SDK finds `ANTHROPIC_API_KEY`, `ANTHROPIC_AUTH_TOKEN` or an `ant auth login` profile on its own. Avoid hardcoding a real key in source code.